**Q: A colleague wants to paste a line from our clearance memo into a press statement. I think that's off limits. Is it?**

A: Your reading matches the skill's own rule. The `clearance` skill, the first-pass trademark triage in the ip-legal plugin of Anthropic's claude-for-legal repository, treats its outputs as internal research that is not to be quoted to customers, counterparties or the press. Privilege is conditional. The skill says the output is "Privileged if the header at the top applies," referring to the work-product header that Claude prepends to the memo from the `## Outputs` section of the plugin's CLAUDE.md, applied according to the user's role. If that header doesn't apply, the skill does not treat the memo as privileged.